A backend engineer at an online bookstore has to send order confirmations, password resets and shipping notices to a growing number of customers. She knows the job she needs done but not which provider to pick or what it will cost.

Jentic, which searches more than 10,000 APIs from inside Claude, can find an API by use case, meaning by the task rather than by a product name. Its Claude marketplace listing gives an example prompt that matches her situation:

"I need to send transactional email at scale. Which APIs fit, and how do they price?"

Transactional email means automated messages triggered by a user's action, like her order confirmations. She can type that prompt as written once Jentic is added to Claude, or adapt it to her own wording, since Jentic accepts plain-language descriptions.